**How to write `inputSchema` for an MCP tool that takes no parameters**

A Model Context Protocol (MCP) server describes each tool's input with a JSON schema in the `inputSchema` field. These steps follow SEP-1613 (created 2025-10-06), a finalized proposal kept as a historical record; check the current MCP specification and its changelog for present requirements.

**1. Do not use `null`.** SEP-1613 says that `inputSchema` MUST NOT be `null`, and that holds for a tool with nothing to configure. The value also MUST be valid under its dialect, meaning the JSON Schema version that it declares or the default one.

**2. Pick how strict the tool should be.** The proposal lists four valid values for a tool with no parameters:

| `inputSchema` value | What it accepts |
| - | - |
| `true` | Any input; the most permissive choice |
| `{}` | Any input; equivalent to `true` |
| `{ "type": "object" }` | Any object, with any properties |
| `{ "type": "object", "additionalProperties": false }` | Only the empty object `{}` |

**3. Write the tool definition.** The example in SEP-1613 uses the last form in the table:

```json
{
  "name": "get_current_time",
  "description": "Returns the current server time",
  "inputSchema": {
    "type": "object",
    "additionalProperties": false
  }
}
```

**4. Check the dialect.** Servers MUST generate schemas that conform to JSON Schema 2020-12 by default. The definition above has no `$schema` field, so it falls under that default. A server that writes a schema in any other dialect MUST include an explicit `$schema` field naming it.